`https://api.anthropic.com` is the base URL of the Claude API, a RESTful API that a developer's own code calls to use Claude. Sending requests to that address has two prerequisites. One is a Claude Console account, and the Console is found at `https://platform.claude.com/`. The other is a way to authenticate, which the developer picks according to where the code runs. The two addresses serve different roles: the account belongs to the Console address, while API requests go to `https://api.anthropic.com`.